**Q: My code trims and rewrites old turns before each request. That was fine on Claude Mythos 5. Will Claude Mythos 5.2 mind?**

It will. On Claude Mythos 5.2, editing earlier turns invalidates the thinking blocks that follow the changed content. If your code builds the `messages` array itself, run the edited-turns test against `claude-mythos-5-2`: send a session with the `thinking-binding-controls-2026-08-01` beta header and `prefix_mismatch_behavior: "drop_block"`, and log `input_transformations`. Fix every `prefix_binding_mismatch` entry that shows up.

After that, keep the history append-only, meaning new turns go on the end and earlier content stays as it was sent. There's a second benefit: an append-only history keeps the prompt cache warm.